Neither the failed requests nor the elapsed retention time come back after a workspace's encryption key returns to service on Claude Platform. Nothing resends the requests that failed during the gap, and retention periods continued the whole time. These are the two limits of re-enabling a revoked or disabled customer-managed key (CMEK), or of restoring Anthropic's access to it. A CMEK is held in AWS KMS, Google Cloud KMS, or Azure Key Vault.